**The Messages API has always needed my system prompt and tools on every call. So I resend them when continuing a Claude message thread too, right?**

No, that habit breaks here. In a message thread (beta, header `message-threads-2026-08-12`), `system` and `tools` are create-only fields. They go on the create request, the one with `"thread": {"type": "create"}`, along with any `cache_control` breakpoints you place on them. The thread keeps those values for later turns.

A continue request, which has `"thread": {"type": "continue", "previous_message_id": "<previous id>"}`, must leave both out. Including either one returns a 400 error. Setting it to `null` does not count as leaving it out and gets the same 400, so check that your request builder omits the keys entirely instead of writing empty values.